**`check-tools` in Claude Code cloud sessions**

`check-tools` is a shell command installed on the VM of a Claude Code cloud session. It reports the versions of most pre-installed tools. It isn't a command typed with `/`; you ask Claude to run it, since Claude runs all VM commands for you. Some tools are missing from its report, such as Ruby, PHP, bun, PostgreSQL, and Redis. For those, ask Claude to run the tool's own version command:

```bash
psql --version
```